**Q: I'm looking through the email-agent demo in anthropics/claude-agent-sdk-demos. Is there a plan for how it keeps data around and shows custom widgets?**

Yes. The email-agent demo includes a UI State and Components Specification, a design document that describes a system for managing persistent UI state and rendering custom components in the email agent. Its central idea is a split between two jobs. State management deals with the data, and rendering deals with the presentation. Actions and listeners are the parts that update state, while components are the parts that visualize it. An action or listener that records a new expense changes the stored data, and a chart component decides how that expense looks on screen.